**Q: I'm new to the Claude Tag API. If I include settings when I set up a Slack channel and one of them gets rejected, what state is the channel left in?**

It stays set up, with every setting unset. In the Claude API beta, POST `/v1/organizations/claude_tag/slack_channels` works in two steps: it first sets the channel up, and then, if you sent `settings`, applies them the way an update would. When the second step is refused, the response you receive is that refusal, but the first step is not undone. The error's `details.slack_channel_id` holds the channel's identifier, so you can correct the values and send them to the Update endpoint, POST `/v1/organizations/claude_tag/slack_channels/{id}`.